**Q: For small tweaks, the TRES settings skill just applies the change without asking, doesn't it? I figured approval was only for the big ones.**

That's mistaken. The tres-settings-management skill in the TRES Finance plugin for Claude Code requires explicit approval before ANY mutation, meaning any GraphQL write, whatever its size. It gives Claude four steps:

1. Show a summary table with the columns **Setting**, **Current Value** and **New Value**.
2. Ask explicitly: "Shall I apply these changes to **{orgName}**?", with the TRES organization's name filled in.
3. Proceed only after the user confirms.
4. After execution, show the confirmed result from the mutation response.

High-risk settings get an extra warning on top of these steps, but the approval requirement applies to all changes.